`synced` is a reserved skill folder name in Claude Code. The directory `~/.claude/skills/synced/` holds skills downloaded from claude.ai, so you shouldn't give your own skill folder that name in any capitalization, including `Synced` or `SYNCED`. If you author a skill (a folder with a `SKILL.md` file) under that name in the enterprise, personal or project location, Claude Code skips it.